**How narrow is a single MCP allowlist entry in self-hosted Claude Managed Agents? I want to know precisely what one line opens up.**

It's narrow on names and wide on ports unless you restrict it. Each entry in `mcp.allowed_hostnames`, the list of Model Context Protocol (MCP) hosts that your server may contact, matches exactly one hostname. Listing `mcp.example.com` leaves `staging.mcp.example.com` and every other subdomain blocked.

Ports work differently. An entry with no port lets anyone who is able to save an agent point that agent at any port on the host. When the machine runs other services besides MCP, name the port in the entry:

```yaml
mcp:
  allowed_hostnames:
    - mcp.example.com:443
```